**Q: I assumed deleted Cowork cloud sessions would show up in the Compliance API with a status like `deleted`. How do I filter for them?**

You can't, because the Compliance API does not return deleted remote sessions (Cowork sessions that run in Anthropic-managed cloud environments). They are absent from List remote sessions (`GET /v1/compliance/apps/sessions/remote`), and the messages endpoint that serves transcripts doesn't return them either.

The defined `status` values are `active`, `paused`, `archived`, `failed` and the transient `pending`, and `deleted` is not among them. Note that `archived` is a lifecycle state of a session that is returned, which makes it different from deletion, where neither endpoint gives you the session.